Inviting organizations to the parent is handled on the Organizations page of the Claude centralized management console at admin.claude.com, in beta on Enterprise plans. An invite brings an existing organization under the company's parent organization. Invites are self-serve for Claude Platform organizations and Team plans on a verified domain. A Claude Enterprise organization can't be invited this way, and bringing one in means contacting the account team.